**Which key can read cost analytics in the Claude API**

Before pulling an organization's cost breakdown from the Claude API, check which key the request uses. Either of two credentials qualifies: an Admin API key, or an API key that has been given the scope `read:analytics`. That requirement applies to the beta Get Cost By Dimension endpoint, `GET /v1/organizations/analytics/cost`, which reports spend in USD over a date range.